The audit template of the design-system skill in Anthropic's Design plugin includes a token coverage table and a component completeness table. Token coverage sets the design tokens that are defined against the hardcoded values found: hardcoded hex for colors, arbitrary values for spacing, and custom fonts or sizes for typography. Component completeness marks each component's states, variants and docs and gives it a score out of 10, as in these sample rows:

```markdown
| Component | States | Variants | Docs | Score |
|---|---|---|---|---|
| Button | ✅ | ✅ | ⚠️ | 8/10 |
| Input | ✅ | ⚠️ | ❌ | 5/10 |
```